Months before his company adopted Terraform, a developer published a set of instructions for Claude by other means. Now he wants Terraform to manage that existing set instead of creating a second one.

The `anthropic_skill` resource in the Anthropic Terraform provider (public beta) supports import. The resource manages a Claude skill, a directory of files with a `SKILL.md` at its root, and an existing skill is imported by its skill ID with the `terraform import` command:

```shell
terraform import anthropic_skill.example_skill '<skill_id>'
```

Here `anthropic_skill.example_skill` is the resource in his configuration, and `<skill_id>` stands for the ID of the existing skill. His configuration should declare every file of the skill in a `file` block, because a new version contains only the files declared there.